An open-source maintainer is building a Claude Code plugin and wants several ready-made prompts to arrive together with it, so that anyone who installs the plugin can run them. He is unsure where the files should go.

The command-development skill in Anthropic's plugin-dev plugin calls these plugin commands: slash commands, meaning prompts in Markdown files, that are bundled with a plugin. They are stored in `plugin-name/commands/`, a `commands` directory inside the plugin's own folder. Their scope depends on installation, since they are available when the plugin is installed. The skill lists their purpose as plugin-specific functionality.

In `/help`, plugin commands are labeled "(plugin-name)". His users can therefore tell them apart from project commands, labeled "(project)", and personal commands, labeled "(user)".